Tracking the current client matter in the commercial-legal plugin of Anthropic's claude-for-legal repository needs no state file of its own. When a user switches matters with the `switch` subcommand of the `matter-workspace` skill, one line of text is rewritten; when the user detaches with `none`, that line takes the value `none — practice-level context only`. The line doing this work is `Active matter:`, which lives under the `## Matter workspaces` heading of the practice-level CLAUDE.md and is the sole authority on the question.